# The legacy slash command in Claude Code's example-plugin

The GitHub repository anthropics/claude-plugins-official contains example-plugin, a plugin that demonstrates Claude Code extension options. One of its files, `plugins/example-plugin/commands/example-command.md`, is a sample slash command, meaning a command that the user invokes by typing a slash and its name. The file exists to show how such a command is structured and which frontmatter options it can carry. Frontmatter is the block of fields between two `---` lines at the top of a Markdown file.

The file uses the `commands/*.md` layout, which example-plugin describes as a legacy format. Its note advises authors of new plugins to prefer the `skills/<name>/SKILL.md` directory format, and points to `skills/example-command/SKILL.md` in the same plugin. According to the note, the two are loaded identically, and file layout is the only difference between them.

A command file of this kind has two parts. The first is the frontmatter. The reference list in `example-command.md` names four fields that commands support: `description`, `argument-hint`, `allowed-tools` and `model`. The example itself sets the first three:

```yaml
---
description: An example slash command that demonstrates command frontmatter options (legacy format)
argument-hint: <required-arg> [optional-arg]
allowed-tools: [Read, Glob, Grep, Bash]
---
```

The second part is the Markdown body, which holds the instructions that Claude follows when the command is invoked. The example gives three steps in order: parse the arguments that the user provided, perform the requested action using the allowed tools, and report the results back to the user.